"We never use these, so why keep them?" asks a code reviewer on a dental-supply ordering assistant, pointing at two tokens saved when each distributor links its Claude organization. The pull request would delete that storage.

The reviewer is right about today's traffic. In Linked billing on Claude Platform (beta), requests sent as the app's operator service account, naming the customer's user profile, don't need the customer's OAuth tokens. The tokens are still worth storing as secrets for two reasons:

- The code exchange returns them only once.
- They are required if the app later uses a separate credential for each customer.

The refresh token, returned when the app asked for `offline_access`, is the costly one to lose. The app can't get it again unless it unlinks the customer and the customer links again, so dropping it now would mean repeating the link with every distributor.